**Server API key or OIDC token: comparing the two credentials**

Self-hosted Claude Managed Agents is a gated offering. Organizations request it from their Anthropic account team, and people whose Claude Console organization has been granted access see its documentation after signing in to the Claude Console and switching to that organization. A running server can authenticate callers in two ways.

| | Server API key | OpenID Connect (OIDC) token |
| --- | --- | --- |
| Availability | Accepted by default | Accepted after you configure single sign-on |
| Who holds it | One key, shared | Each person or service gets its own from your identity provider |
| Access level | The same as the `admin` role | `admin`, `developer`, or `user`, based on the token's groups |
| Environments | Creates, changes, and deletes them, and creates their keys | The same for `admin`, while `developer` and `user` list them, read them, and run sessions in them |

Single sign-on adds the second credential without removing the first. The key remains valid, with administrator access.

Tokens need no separate endpoints. Wherever the server API key is accepted, a caller can send this header:

```
Authorization: Bearer <token>
```

A `401` response to a token means that it failed a check. Search the server log for `oidc token`, and the matching line states the reason.

In practice, an engineer who only runs sessions in an existing environment is served by a token with the `user` role. A provisioning job that creates environments and their keys needs either a token that maps to `admin` or the server API key.